Guessing from message text which desktop tool a chemist used is the workaround inside a materials lab's usage browser, and it mislabels conversations often. The Compliance API local session endpoints on Claude Platform (`/v1/compliance/apps/sessions/local`, Claude Enterprise organizations only) identify the product in the `product_surface` value of each session. For products running on the user's machine, the browser can use a lookup like this Python one:

```python
LABELS = {
    "cowork": "Cowork in Claude Desktop",
    "claude_code": "Claude Code",
    "claude_science": "Claude Science desktop app",
    "claude_in_chrome": "Claude in Chrome",
}
```

The value `claude_code` covers Claude Code in the terminal, in Claude Desktop, or in an IDE extension. The value `claude_in_chrome` covers Claude in Chrome's classic side panel and scheduled shortcuts. Coverage of Claude Science and Claude in Chrome is in beta.